**The `prompt` of a resuming query (Python Claude Agent SDK)**

The `prompt` argument of `query()` is where the agent ID goes when you resume a subagent in the Claude Agent SDK. The ID, parsed earlier from the Agent tool result, is written into the prompt text along with the follow-up request. The options hold the rest: `resume` takes the session ID, and `agents` takes the same custom definitions (`AGENTS`) that the first query used.

```python
async for message in query(
    prompt=f"Resume agent {agent_id} and list the top 3 most complex endpoints",
    options=ClaudeAgentOptions(
        allowed_tools=["Read", "Grep", "Glob", "Agent"], agents=AGENTS, resume=session_id
    ),
):
    if hasattr(message, "result"):
        print(message.result)
```